**Two keys or one? Our deploy bot has to create a Claude Enterprise plugin and then check its scan result.**

One key is enough if it carries two scopes. In the Plugins API, which serves Claude Enterprise organizations only, an Enterprise Admin API key with `write:plugins` can call every `POST` and `DELETE` endpoint and can validate marketplaces. That scope stops short of reading. The upload to `POST /v1/organizations/plugins` is covered, but the follow-up `GET /v1/organizations/plugins/{plugin_id}` that returns `content_scan` is a read, which `write:plugins` does not grant. Scopes stack on a single key, so ask your organization's primary owner to create the bot's key with both `write:plugins` and `read:plugins`. The bot can then upload the plugin and fetch it back with the same credential.